**Host matching: `allowed_hosts` and `allowed_domains`**

The environment's `allowed_hosts` and a web tool's `allowed_domains` match hosts differently in Claude Managed Agents (beta). In `allowed_hosts`, `example.com` matches only `example.com` and not `www.example.com`, while `*.example.com` matches every subdomain but not `example.com`. In `allowed_domains`, `example.com` matches the domain and every subdomain. If the agent needs a site and all of its subdomains, list both forms in the environment, and otherwise list exact hosts.

```python
"allowed_hosts": ["example.com", "*.example.com"]
```